Two cautions apply to a back end that charges Claude usage to customers' organizations. First, the underlying Claude Platform OAuth is prerelease software offered as a Beta Service: production suitability isn't assured, and behavior, parameters, or endpoints may be altered while the beta lasts. Second, whenever a Claude API call includes `billing_policy`, a beta header must go with it, while calls without that field can leave the header off. For Linked billing, that beta header is `user-profiles-billing-2026-10-01`.